Priya manages grants for a youth arts nonprofit. She wants a questionnaire that pulls every relevant detail about her reporting process out of her head, but she is unsure what to request.

In Claude.ai, she can ask Claude for a workflow improvement planning artifact, a template that she fills out. Her prompt should ask for questions on five topics: what the current workflow looks like, where the pain points and bottlenecks are, what inputs and outputs are involved, what success would look like, and which constraints apply.

The prompt should also describe the format. Priya asks for clear sections, fill-in-the-blank areas, and helpful prompts that keep her from missing details. She requests that completing it produce a file she can give back to Claude, and that the artifact end with instructions for using the completed template with Claude.